**`ENABLE_PROMPT_CACHING_1H`**

`ENABLE_PROMPT_CACHING_1H` is an environment variable that requests a 1-hour TTL on prompt cache writes in the Claude Agent SDK. It can be exported in a shell or container environment, or passed through `options.env`. It asks for the longer TTL on every request, both in the main conversation and outside it (subagents, for example), unless a per-bucket TTL control overrides it. Writes with a 1-hour TTL are billed at a higher rate than 5-minute writes. In Python:

```python
from claude_agent_sdk import ClaudeAgentOptions

options = ClaudeAgentOptions(env={"ENABLE_PROMPT_CACHING_1H": "1"})
```